A platform engineer named Sofia maintains Claude Code installs that run on Claude Models on Google Cloud (Anthropic managed). Some machines are pinned to older releases. She assumes that the second-model consultations her developers configured will stop everywhere on the same day.

That assumption holds only for newer installs. The feature is the deprecated Claude Code advisor, a second model that Claude consults during a task. On Claude Platform on AWS and on Claude Models on Google Cloud (Anthropic managed), it turns off on January 20, 2027 UTC with Claude Code v2.1.353 or later. Anyone on an earlier version has to turn the advisor off personally to stop using it.

Sofia should check each machine's version. Those on v2.1.353 or later follow the January 20 date, and developers on earlier versions must switch the advisor off themselves.